**Q: Say one of tinyshop's event handlers blows up halfway through. What's meant to happen to the other handlers?**

They still run. The messaging rules in the `RULES.md` of tinyshop, a sample shop service in Anthropic's claude-cookbooks repository, say that one failing event handler never stops the others. Every handler that is subscribed when an event is published gets that event exactly once, so it is neither skipped nor delivered twice.

Two more rules share the "Messages" heading, and both limit when messages are sent. A customer who opted out gets no email of any kind. No digest is sent when nothing is pending.